"The third one down on the left," a traveler types, and a conversation designer named Tomás wants the hotel assistant to know which listing that is. Anthropic's "A guide to the anatomy of effective commerce agents" (September 2, 2026) points to presentation tools, which are UI components that the model calls as tools. They give the agent a record of what is on screen, because the layout sits in the messages array, in the arguments of the last presentation call. A phrase like "the first hotel" can be resolved from there.

One condition applies: the arguments have to reflect the rendered layout. Tomás should structure them the way the UI is structured, as ordered rows and carousels, rather than as a flat list that the client rearranges after the call.